Which checks must pass, where a person approves, and what agents are permitted to change are all questions that the customer answers when autonomous agents take engineering work from ticket to production in this product. The Claude Marketplace listing for Cosmos by Harness puts these customer decisions under the heading "Human in the loop", one of the items in its list of what users can do.